**The IRC built its Burkina Faso health dashboard in ordinary Claude chat, without Claude Code. Correct?**

Correct. Kristy Crabtree, global lead of technology for programs at the International Rescue Committee (IRC), told Anthropic: "And we just did it in the chat. We didn't even need Claude Code, that's the amazing thing." The result was an HTML dashboard for frontline health data in the Burkina Faso pilot. Crabtree added that once the base HTML file exists, making changes is a quick process done with natural language. Anthropic's customer story on the IRC cites 20 minutes to create HTML dashboards in Claude.